A new office coordinator at a community theatre has inherited the newsletter from a colleague who left. Before drafting anything, she wants basic facts about the mailing account itself and the senders set up in it.

The theatre's account is with Brevo, and the Brevo plugin for Claude includes two account-level tools. They are the first two of the 21 tools on its Claude marketplace listing: `accounts_get_account` and `senders_get_senders`. The first name refers to the account and the second to its senders, and both are "get" tools.

To use them, she opens claude.com/marketplace/plugins/brevo, chooses "Add to Claude" and connects the theatre's Brevo account. She can then ask about the account and its senders in the conversation before moving on to a draft email campaign, which is saved to Brevo for her review.